**`BetaAnalyticsConnectorChatCoworkUnifiedMetrics` (Claude API, beta organization Analytics)**

`BetaAnalyticsConnectorChatCoworkUnifiedMetrics` describes a connector's use in Chat and Cowork unified on one day, as part of the Claude API's beta organization Analytics API. Within it, `chat` holds the connector's use in chat conversations and `sessions` holds its use in Cowork sessions. `BetaAnalyticsConnectorChatCoworkUnifiedChatMetrics` and `BetaAnalyticsConnectorChatCoworkUnifiedSessionsMetrics` cover, respectively, use in chat conversations and in Cowork sessions recorded while members had Chat and Cowork unified turned on.

```
BetaAnalyticsConnectorChatCoworkUnifiedMetrics object
BetaAnalyticsConnectorChatCoworkUnifiedChatMetrics object
BetaAnalyticsConnectorChatCoworkUnifiedSessionsMetrics object
```